Last month, the CTO of a pet-adoption platform got an email when one workspace hit its ceiling. This month, all Claude requests stopped and her inbox stayed empty. Her address is the one used at AWS Marketplace sign-up, and she isn't on any recipient list.

On Claude Platform on AWS, the notice depends on what stopped the requests:

- **Tier cap:** the organization's **Email recipients** and the Marketplace sign-up address.
- **Organization spend limit:** only the organization's **Email recipients**.
- **Workspace spend limit:** that workspace's **Email recipients** (or the organization's, if the workspace has none), plus the Marketplace sign-up address.

The silence fits an organization spend limit, the one case that skips the sign-up address. To hear about it next time, she should be added to **Email recipients** under **Organization limit** on the Claude Console **Spend limits** page.